**Q: Which of Shahboz Ibragimov's agents keep Salesforce opportunities current and deal with meeting follow-ups? I'd love to stop doing both by hand.**

A: Two separate agents cover those jobs in the Nakama, the fleet that the Anthropic Japan sales rep runs on Claude Managed Agents and wrote about in October 2026. Shoudan ("opportunity") reads recent customer interactions and pushes updates into Salesforce, so opportunity records stay current without manual data entry. Nokori ("what remains") runs at the end of the day. It scans his calendar, reads the meeting transcripts attached there, summarizes each meeting, and drafts the follow-ups. Those follow-up drafts come from the knowledge base that the fleet's agents share.